**Order of threads in a Managed Agents session listing**

Primary first, then children in spawn order: that is how the Claude API arranges a session's threads in reply to `GET /v1/sessions/{session_id}/threads`, the beta Managed Agents endpoint List Session Threads. A child that was spawned earlier therefore appears ahead of one spawned later. A cursor for the following page, string or null, is returned as `next_page`, while the ordered `BetaManagedAgentsSessionThread` objects themselves sit in the array called `data`.